Thirty days is the threshold past which a litigation matter's record counts as stale in a briefing from Anthropic's claude-for-legal repository. Once `last_updated` is older than that, a flag goes at the top, and the user receives a suggestion to run `/litigation-legal:matter-update [slug]` for that matter when the meeting is over, so the discussion gets recorded. Both steps are instructions to Claude in the litigation-legal plugin's `matter-briefing` skill.